**Checking a naming convention against the EFS rules**

A company whose buckets follow a pattern like `Team.Logs-` would need a different style for customer-owned storage in Enterprise Frontier Safeguards (EFS, beta). That example has capital letters, contains a dot and ends in a hyphen, and each of these is disallowed. A usable Amazon S3 name is globally unique, has between 3 and 63 lowercase letters, digits and hyphens, and begins and ends with a letter or digit. The field that these limits govern is `bucket_name` in the registration's `provider_config`.